Specific quantified parameters are mandatory for all three outcomes that Anthropic's initiating-coverage skill asks Claude to describe in a report. For the most likely one, the base case, Claude supplies a rationale. Downside triggers and parameters belong to the bear case, while the bull case needs parameters, catalysts, probability and valuation. With a comparison table and analysis added, these elements form Scenario Analysis, which Task 5 of the skill marks as critical. The skill sits in the anthropics/financial-services repository's equity-research plugin.